**Q: I've maintained a production service for years and rarely start anything from scratch. I figured Claude Code was for greenfield work. Am I wrong?**

Maintenance is part of what Claude Code is designed for. The last of the five lifecycle stages that the coding agent covers is called Support and scale, and it includes three kinds of work: debugging errors, carrying out large-scale refactors, and monitoring usage and performance. For debugging, you can paste a stack trace or log output and have Claude Code map it back to the responsible code. For a refactor across multiple files, plan mode lets you review every planned change before a file is edited.